Questions such as "why is the gate not showing" or "why did the text duplicate" have one place to look in the assistant-ui × Claude Managed Agents quickstart: which `applyEvent` branch handled the event in question. That works because the translation from session events to assistant-ui messages is one pure function with no knowledge of React or fetch. For anyone altering the translation, the setup guide's advice is to edit the unit test before the code; `npm test` runs it, folding the golden turn from the wire protocol. The function lives in `lib/managed-agents/reducer.ts`.